Sending the same removal twice is harmless when taking a service account out of a workspace through the Claude API. Suppose a cleanup script deletes a membership, loses the response, and retries: the second request gets a 200 just like the first, although nothing is left to remove. This property is called idempotent removal, and it is how the Delete Service Account Workspace Member endpoint (`DELETE /v1/organizations/workspaces/{workspace_id}/service_accounts/{service_account_id}`, among the beta organization endpoints) behaves. Retries need the same `org:admin` OAuth access token as any other call to it.